**I write SQL daily but don't know Allium's table layout. Does the Allium connector for Claude only cover a handful of major chains, and would I have to find tables myself?**

Neither limit applies, going by Allium's Claude marketplace listing. The listing says the connector can run SQL across 135+ chains, which is well beyond a handful. It also says the connector can find the right table in Allium's schemas and docs, so you do not need to know the layout before you start. The connector's tool list matches this description: it includes `search_schemas` and `search_docs` for lookup and `run_sql_query` for running SQL.